Claude Platform on AWS and Claude Models on Google Cloud (Anthropic managed) share a rule for Enterprise Frontier Safeguards (EFS, in beta). A company that serves customers from a separate organization applies from that organization. To use EFS in its internal organization, the company contacts its account team. It does not open the Verification Portal, Anthropic's site for applying to programs, from the internal organization.